The Claude Cookbook's "Session memory compaction" recipe (January 2026) concentrates on manual control patterns for conversational applications. The developer writes the session memory prompt, implements background threading in Python and chooses the compaction strategy, where compaction means compressing a long Claude conversation into a summary. Automatic SDK-based compaction in agentic workflows is outside its focus. For that case it refers readers to a related recipe, Automatic Context Compaction.